Marcus drives a delivery route and has three relatives visiting next month. His brother follows basketball, his mother likes musicals, and his niece wants to see a band. He would like one place that covers all three kinds of outing.

The Ticketmaster plugin in the Claude marketplace is described as covering that range. According to its listing on claude.com, the Ticketmaster app makes "it easy to discover upcoming concerts, sports games and theatrical productions, helping you find events you love and secure your seats in just a few taps." Those three categories match what his family is asking for: a game, a stage show and a concert. The claim about ease and speed is the listing's own description of the app.

Marcus can add it from claude.com/marketplace/plugins/ticketmaster with the "Add to Claude" button.